A learning coordinator named Tobias is putting together a lunchtime session for coworkers. Some of them use Claude.ai, some use Claude Cowork, and a few have asked about Claude in Chrome. He wants examples sorted by product, and he cannot tell where the Chrome ones would be.

The use cases page of Claude Academy, at academy.claude.com/use-cases, is already arranged this way. Its examples sit under three headings: Claude.ai, Claude Cowork, and "More ways to use Claude". Each heading has a "View all" link. Claude in Chrome has no heading of its own name on that page. Its use cases, such as "Compare products across sites" and "Log sales calls to your CRM", appear under "More ways to use Claude", so Tobias should look there for the Chrome part of his session.